**Decision guide: which part of Claude Ship fits the job?**

Claude Ship, for Team and Enterprise plans, has three agents that work on a team's GitHub pull requests: Code Review, PR Steward (public beta), and Claude Approvals (public beta). Claude Code also has a `/ship` command. Match your need to one of the cases below.

**You want a review and fixes locally, on one of your own pull requests.** Run this command in Claude Code:

```
/ship
```

**You want problems flagged on the team's pull requests.** Choose Code Review. It examines the change alongside the surrounding code for issues such as broken edge cases, logic errors, and security vulnerabilities, then leaves severity-ranked inline comments on the lines involved.

**You want feedback and failing checks worked on.** Choose PR Steward, which pushes commits with fixes.

**You want to know who still has to approve.** Choose Claude Approvals, which checks the pull request against a policy that you write.

**You want the whole path covered.** Use the three agents together. They can carry a pull request from review through fixes to an approval decision, which saves the team from managing each step manually.

**You want an agent to approve or merge after it fixes things.** PR Steward is the wrong choice for this, because it is designed not to approve or merge pull requests. Require the approvals that you want with GitHub branch protection. Your settings and GitHub branch rules determine what merges.